The 8000x8000 px ceiling is the largest set of dimensions allowed for any one image sent to Claude. It is not the limit in every case. Once a single API request holds more than 20 images, a stricter per-image dimension limit takes over, and it covers every image in that request. Any image above the stricter figure is rejected with an `invalid_request_error`. The error message references "many-image requests" and gives the limit currently in force, in pixels.